What happens now to a ticket that is ambiguous or an edge case? Which automated rules or workflows already run, and when do they break down? A developer who can answer these questions knows more about how people handle such tickets and can work more effectively with Claude on routing them. They are among the questions to consider when studying the existing ticketing system before building Claude ticket routing.